**Q: New to plugins here. I have Project Artifact installed, so how do I get my first status page out of it?**

Run the Project Artifact plugin's slash command followed by a project name:

```
/project-artifact my-project
```

Here `my-project` stands for the name of your project. Then point the plugin at your project sources, such as repos, docs, and trackers.

From there the plugin gathers context, generates a self-contained HTML status page, and publishes it as a private artifact on claude.ai. Publishing depends on the built-in Artifact tool, which requires a claude.ai login. You can share the page afterward from the claude.ai viewer.